A company that offers its own customers and end users a product or service powered by the Claude Agent SDK needs to know which terms cover that use. A specific component or dependency may fall under a different license, which its LICENSE file indicates, and to that extent it is excepted. Otherwise, the governing agreement for using the SDK, customer-facing use included, is Anthropic's Commercial Terms of Service.